In Claude Desktop on 3P, the agent is the Claude Code engine that the app runs for every session in the Claude and Code tabs. It does not read the operating system's proxy settings itself. At session start the app asks the OS, or its PAC (proxy auto-configuration) script, which proxy applies to the inference endpoint. When that answer is `DIRECT` or offers only a SOCKS proxy, the agent can end up connecting directly, even though the app window's own traffic still goes through a proxy.